**Why a model can't be chosen as a role's default**

While editing a custom role in a Claude Enterprise organization, you may find that a certain Claude model can't be selected as the model its members' new conversations start on. A role can only be given a default from the models it has access to. If you pick nothing, the role has no starting model of its own, and the Default model setting on the role's Models tab stays at "Organization default."